Dmitri, a data analyst, wants one button in a Claude Code pane that counts the queries he has verified, and he wants a press to build on what his other local sessions saved. A Claude Code mod, a plugin whose JavaScript draws the pane, does this with two stores. `$.store` keeps the saved number and is shared by local sessions running the mod. `$.state` holds session values and redraws a site whose `ui.render` hook read the value.

The button re-reads, saves, then updates the drawing. Here `count` is an atom, a named `$.state` value with a default, and `update` is imported from `claude-code`:

```javascript
onPress: async () => {
  const saved = Number((await $.store.get('count')) ?? 0)
  await $.store.set('count', saved + 1)
  await update($, count, () => saved + 1)
}
```

The `get` and `set` aren't atomic, so a write from another session between them is lost.